**Is an advisor a single point of failure for long jobs?**

*I'm hesitant to enable the advisor on a Claude Managed Agents agent that does multi-hour migrations. If that second model call goes wrong halfway through, I figure the whole turn is lost.*

It isn't lost. The advisor is a model that the session's primary thread can consult mid-turn for strategic guidance, such as planning an approach or getting unstuck, and a failed consultation never fails the agent's turn. The agent is given a generic notice in place of advice and carries on with its work. What you lose is the guidance from that one consultation. The same holds if you abandon a consultation yourself with a `user.interrupt` carrying the advisor thread's `session_thread_id`. Managed Agents is in beta.